Reconciling resources, in Claude Managed Agents, means comparing a task with what the session will really have, before the session is created. Three matches are required. Every action in the task maps to a configured tool or MCP server. Every MCP server has a credential in a vault. Every file or host that the task refers to is mounted or reachable. Without this check, a missing tool, credential, data mount or piece of context surfaces mid-run, where the session flails and gives up even though the ask was clear.